**Q:** Does Claude Platform on AWS actually exercise my KMS key during CMEK setup, or does it just store the ARN and trust me?

**A:** It exercises the key. When you attach a customer-managed encryption key (CMEK) to a workspace, Claude Platform on AWS makes one encrypt call and one decrypt call against that AWS KMS key. Both calls depend on the key policy, the JSON document that says who may use the key, so a policy mistake surfaces at the attach step. You may see it as a KMS access error. If that happens, reread the policy you wrote, including the account ID and any compartment IDs or workspace ARNs it lists. A successful attachment is permanent, so pick the key and workspace carefully.